**Cleaning up tool arguments without editing history**

Applications often tidy the arguments of a tool call before running it. The cleaned version must stay out of the stored conversation when preserved thinking is in use, because the Claude API checks each replayed `thinking` block against the history that came before it. Keep two values: the `tool_use.input` that the API returned, which is echoed back exactly, and a normalized copy that only the tool executor sees. A harness that replays the normalized or re-encoded version fails the check with pattern `tool_use_rewritten` and kind `blocks_modified`.